**I maintain a server that leans on a deprecated MCP feature. Can the maintainers just agree among themselves to push the date back, or undo the deprecation?**

Not informally. SEP-2596 (created 2026-04-17), which sets the Model Context Protocol's feature lifecycle and deprecation policy, requires a SEP, the project's formal proposal, for any change to a deprecation or removal other than executing the removal itself. Extending the timeline needs one, shortening it needs one, and restoring the feature from Deprecated to Active needs one.

Carrying out the removal after the minimum deprecation window is the single step that takes no SEP, because it follows a decision already made. If you want more time or a restoration, you can propose it yourself: any contributor may do so through the SEP process, and the Core Maintainers approve it.